Enterpret, when connected to Claude, lets a user ask what customers are saying across several kinds of feedback: support tickets, sales call transcripts, app reviews, NPS and CSAT surveys, and Slack. Enterpret unifies these in what it calls the customer context graph, which holds the user's combined customer feedback.